**Polling and reading a batch that was created with a beta**

*Creation works now through `client.Beta.Messages.Batches` in Go. What about my polling loop and the type switch over results? Can those stay as they were?*

They need the beta twins as well. In the Claude Go SDK, a beta message batch is polled with `BetaMessageBatchGetParams` where you had `MessageBatchGetParams`, and its results are requested with `BetaMessageBatchResultsParams` where you had `MessageBatchResultsParams`:

```go
batch, err = client.Beta.Messages.Batches.Get(ctx, batch.ID, anthropic.BetaMessageBatchGetParams{})

stream := client.Beta.Messages.Batches.ResultsStreaming(ctx, batch.ID, anthropic.BetaMessageBatchResultsParams{})
```

In the type switch, the success case changes from `anthropic.MessageBatchSucceededResult` to `anthropic.BetaMessageBatchSucceededResult`. Both params structs are still passed when empty, and you should still match results by `CustomID`, since they arrive in any order.